Mailboxes, online stores and email marketing contacts held at Hostinger can be managed by asking Claude in Claude Code, and so can subscriptions and orders. Claude reaches these resources through Hostinger's remote MCP server. The tool that provides this is the Hostinger Connector, a plugin in the Claude plugin marketplace that also handles deployments, domains and VPS servers.